A technical writer asks Claude for a mermaid diagram of her team's release process, and the result doesn't display the way she expected. She takes a screenshot and starts hunting for somewhere to send it, then gives up and complains to a coworker.

The reporting route is in the chat she already has open. Her diagram is an artifact, the same kind of output as an HTML or React app, a markdown document or an SVG. With code execution and file creation turned on, Claude makes artifacts in its computing environment, and Anthropic asks users to send issues or feedback about them through the thumbs up/down functionality when chatting with Claude. She can use thumbs down to report the problem with the diagram, or thumbs up when an artifact turns out well. Slight differences in how artifacts look are expected with file creation enabled.